With a demo due tomorrow morning, Adaeze, a freelance developer, needs a working interactive interface for a Model Context Protocol (MCP) project. She has started creating config files one at a time and is running out of evening.

What she is building is an MCP App, an interactive UI application that combines MCP tools and resources. The fastest way to create one is an AI coding agent equipped with the MCP Apps skill, named `create-mcp-app`. A skill is a folder of instructions and resources that the agent loads when relevant, and agents with Skills support can scaffold a complete MCP App project.

Adaeze installs the skill in her agent, asks it to build the app, and runs the result on Node.js 20 or higher. Manual setup remains the alternative for anyone who isn't using an AI coding agent or prefers to understand the setup process.